Requests won't warn you if the retention settings on your two Claude workspaces are wrong, so verify them by eye before moving traffic from customers eligible for zero data retention (ZDR). Standard 30-day retention should be set on the ineligible group's workspace and absent from the eligible group's; finding it on the latter means a message to the Anthropic account team. An organization admin checks this at platform.claude.com/data-controls/retention, the Data retention page of the Claude Console, selecting each workspace if a dropdown menu is shown at the top.